**I'm on a Claude subscription, so I figured workflow agents in Claude Code get the same cache lifetime as my main chat. Right?**

No. Requests from an agent in a dynamic workflow (a script that orchestrates subagents) sit outside the main conversation's cache TTL bucket, where TTL means how long a cached prompt is kept. A workflow agent's prompt cache lasts five minutes by default, and that default applies on a Claude subscription as well.

If you want it to last an hour, set `subagentPromptCacheTtl` to `1h`. Weigh the cost before changing it: the API charges a higher rate for 1-hour cache writes.